**Which beta header does Claude Managed Agents need, and do I add it by hand?**

The header is `managed-agents-2026-04-01`, and Claude Managed Agents, Anthropic's beta surface for hosted stateful agents, requires it. If you call the API through the Anthropic SDK, you don't have to attach it yourself for these four groups of calls:

- `client.beta.agents.*`
- `client.beta.environments.*`
- `client.beta.sessions.*`
- `client.beta.vaults.*`

The SDK applies the header automatically on every call in those groups. The requirement belongs to Managed Agents itself, so a request made without the SDK, such as one from cURL, still needs `managed-agents-2026-04-01`.